**`401 authentication_error` and `403 user_profile_billing_not_authorized` for unlinked customers**

`401 authentication_error` is one of two errors to expect once a customer is unlinked in Linked billing (Claude Platform OAuth, beta). It can come back on a request sent with the customer's access token. The general result for a request that bills the unlinked customer is `403 user_profile_billing_not_authorized`. Neither error bars you from serving the customer, since `bill_to: "self"` runs their requests at your own cost.